Subagent names in Claude Code survive a restart only in part. After you restart and resume the session, names that Claude gave from the main conversation since its last compaction still work. A name from before that compaction doesn't. Before v2.1.299, no name survived a restart, and a send by name was refused even when the agent ID still worked. Subagents that launched as agent team teammates aren't covered by this rule and fall under the agent team limitations.